**Synchronized output in terminals that Claude Code can't detect**

Some terminal emulators, Emacs `eat` for one, implement BSU/ESU yet never answer the capability probe, so Claude Code misses their support for DEC private mode 2026 synchronized output. Setting `CLAUDE_CODE_FORCE_SYNC_OUTPUT` to `1` turns the mode on regardless of detection. Under tmux the setting does nothing. It differs from `CLAUDE_CODE_NO_FLICKER`: that variable moves Claude Code to fullscreen rendering, whereas this one keeps the current renderer.

```json
{
  "env": {
    "CLAUDE_CODE_FORCE_SYNC_OUTPUT": "1"
  }
}
```